**Effort support by model family on the Claude API**

Effort has the same model coverage in the Messages API and in Managed Agents on the Claude API:

- **Claude Fable:** 5.2, 5.1, 5
- **Claude Mythos:** 5.2, 5.1, 5, Mythos Preview
- **Claude Opus:** 5.6, 5.5, 5, 4.8, 4.7, 4.6, 4.5
- **Claude Sonnet:** 5.6, 5.5, 5, 4.6
- **Claude Haiku:** 5.5

The list describes the Claude API itself. Other platforms, such as Amazon Bedrock, have their own model lists for the parameter.